**Q: Reran my setup script, got `storage_already_registered` from the Claude Admin API. Now what?**

Your organization has registered this bucket before, so its record already exists. In Enterprise Frontier Safeguards (beta) customer-owned storage, that record is called an External Storage, and `storage_already_registered` is the value you see in `error.details.error_code` when you try to register the same bucket again.

Look up the existing record with this request:

```
GET /v1/organizations/external_storage
```

Find the External Storage for your bucket and take its `id`, a value shaped like `estrg_01SDCCSbTxrXDpWc1phhtcfK`. Continue the setup with that `id` wherever a later step, such as activating the bucket, asks for one.